**Design note: a spend dashboard for a parent organization**

*Data source.* The dashboard reads Get Cost By Dimension, `GET /v1/organizations/analytics/cost`, on the Claude API. The endpoint is in beta and every call carries `analytics-usage-cost-2026-08-24` in `anthropic-beta`. It requires a key with the `read:analytics` scope or an Admin API key.

*Organization picker.* Selections map to `organization_ids[]`, given as organization UUIDs or `org_` IDs, and the per-child view uses `group_by[]=organization_id`. This filter works only with a key created at the parent organization level. The picker lists actual children only, since any other ID matches nothing. It also hides children with HIPAA readiness enabled: the report excludes them and naming one produces a 400.

*Product picker.* An empty selection sends no `products[]` parameter, which means all products. The options are the fourteen accepted surfaces: `chat`, `chat_cowork_unified`, `claude_code`, `claude_console`, `claude_design`, `claude_in_chrome`, `claude_meetings`, `claude_tag`, `cowork`, `managed_agents_api`, `message_batches_api`, `messages_api`, `office_agent` and `science`.

*Drill-down.* Finer views group by `workspace_id` or `user_profile_id`. Narrowing uses `workspace_ids[]` with `wrkspc_...` IDs or `user_profile_ids[]` with `uprof_...` IDs, and the interface caps each list at 100 entries.

*Rejected: a cost-code filter.* The `tags` filter would suit chargeback. `tags[claude_project][cost_code][]=CC4410` selects usage by the tags of its claude.ai Project, and the `tags[claude_apps]` form matches what `tags.claude_apps[cost_code]` shows when grouping. A parent organization's key receives a 400 for either, as does an organization that can't use these tags, so this dashboard omits the feature. Any separate tool that adds it should account for tag keys and values being in the URL, where request logs can capture them.